Fewer "how do I do this" support tickets and skills passing between teams are among the signs Anthropic expects once a financial firm spreads Claude beyond its pilot. At that point admin-managed plugin marketplaces distribute the pilot's successful plugins and skills across the organization, and people joining the firm have encoded workflows available from their first day. The Claude adoption roadmap in "Claude for the financial industry" calls this stage Scale, its third phase.